A backend engineer at an insurance technology firm is asked which parts of the support platform's connections to other systems would be covered if the team added its plugin to Claude. The platform is Lorikeet, and the Lorikeet plugin's page in the Claude marketplace on claude.com names eight tools that bear on her question:

```
list_tools
list_integrations
list_integration_endpoints
list_integration_instances
list_apis
get_api
list_auth_configs
get_auth_config
```

She sorts them into groups for her reply. Integrations have three tools: `list_integrations`, `list_integration_endpoints` and `list_integration_instances`. APIs have a pair, `list_apis` and `get_api`. Authentication configurations also have a pair, `list_auth_configs` and `get_auth_config`. The remaining tool, `list_tools`, stands alone. All eight names start with either `list_` or `get_`, and the listing presents them as names without parameters or descriptions.